**Q: Could someone walk me through the clicks? We've decommissioned the wiki server behind our Claude Platform MCP tunnel, and nothing else uses that tunnel.**

Since no MCP server in your private network needs the tunnel's traffic anymore, archive it in the Claude Console:

1. Go to the MCP tunnels page at `platform.claude.com/workspaces/default/resources/mcp-tunnels`.
2. In the sidebar, use the workspace picker to select the workspace that holds the tunnel.
3. Find the tunnel in the list and open its row menu.
4. Select **Archive**.

You need the admin role in your organization to do this. Confirm you have the correct row before step 4, because archiving is permanent and the tunnel stops accepting connections right away. MCP tunnels on Claude Platform are a research preview feature.